**Q: How many tools does the Trello connector for Claude have?**

Fifteen. The Trello listing in the Claude marketplace names each tool, meaning each operation that the connector makes available to Claude, and the names fall into three groups. Eight are read tools, whose names begin with `trelloRead`, such as `trelloReadBoard` and `trelloReadCard`. Six are write tools, whose names begin with `trelloWrite`, such as `trelloWriteBoard` and `trelloWriteCard`. The remaining one is a search tool, `trelloSearch`. Eight read tools, one search tool and six write tools make up the total of 15, so the connector offers slightly more reading tools than writing tools.